While mapping the onboarding flow of a fitness-studio scheduling assistant, a front-end developer leaves the return route blank, assuming customers see a "success" message elsewhere once they agree to pay for their Claude usage.

That assumption leaves a gap. In Linked billing, the beta Claude Platform OAuth feature that lets a customer's Claude organization pay for an app's usage, the approval page on `auth.claude.com` ends with a **Link and authorize** button. Clicking it sends the browser straight back to the developer's app, and Anthropic shows no confirmation screen in between. The app's return page is therefore the first thing the studio owner sees. The developer can put a "connected" message there. Separately, Anthropic emails the organization's Admin and Billing members when the connection is made.